**`zoomSdk.addEventListener` in the Zoom Apps SDK**

`zoomSdk.addEventListener` subscribes a Zoom app to an event by taking the event name and a handler function that receives the event object. It is the last of three steps shown in the events reference of the partner-built Zoom plugin for Claude. The app first imports `zoomSdk` from `@zoom/appssdk`, then awaits `zoomSdk.config()` with a `capabilities` array and `version: '0.16'`.

```javascript
import zoomSdk from '@zoom/appssdk';

await zoomSdk.config({
  capabilities: ['onMeeting', 'onParticipantChange', 'onAuthorized', ...],
  version: '0.16'
});

zoomSdk.addEventListener('onMeeting', (event) => {
  console.log('Meeting event:', event);
});
```